**`CLAUDE_CODE_GOAL_CHECKIN_MINUTES`**

`CLAUDE_CODE_GOAL_CHECKIN_MINUTES` sets how many minutes background work can keep an active goal waiting before Claude Code asks Claude to check on it. The default is `30`, and `0` turns check-ins off. Give whole minutes in plain digits, no higher than `10080`, which is one week. Any other value is treated as unset, so the default applies. The variable requires Claude Code v2.1.234 or later.

```bash
export CLAUDE_CODE_GOAL_CHECKIN_MINUTES=60
claude
```